A legal assistant is opening a file for a returning client's contract renewal. The firm handled a renewal for the same client before, and she is tempted to give the new file the old name.

That name will be turned back. The matter-workspace skill in the privacy-legal plugin of Anthropic's claude-for-legal repository identifies each matter by a slug, a short name written in lowercase with hyphens, such as `acme-msa-2026`, `zenith-renewal` or `vendor-xyz-nda`.

Suppose she runs:

```
/privacy-legal:matter-workspace new zenith-renewal
```

Before any intake, the `new <slug>` subcommand checks that the slug is not already present in `matters/<slug>/` or in `matters/_archived/<slug>/`. The check covers closed matters as well as open ones. If the slug is reused, the skill has Claude ask her to pick a different one.